A bare ID, as in `agent: agent.id`, is one way to point a new Claude Managed Agents session (beta) at an existing agent. When Ruby code should name the agent's version as well, for instance when starting a session for an MCP-enabled GitHub agent, it passes a hash with three keys: `type`, set to `"agent"`, then `id` and `version`. That hash is the value of `agent:` in `client.beta.sessions.create`, and `vault_ids:` brings the MCP credentials.

```ruby
agent_ref = {type: "agent", id: agent.id, version: agent.version}

session = client.beta.sessions.create(
  agent: agent_ref,
  environment_id: environment.id,
  async_tools: {type: "enabled"},
  vault_ids: [vault.id]
)
```